**Steps to add a Google Cloud KMS key on Claude Enterprise? I'm the Owner.**

Customer-managed encryption keys (CMEK) for Claude Enterprise are set up in claude.ai:

1. Under **Organization settings**, open **Data and privacy** (`https://claude.ai/admin-settings/data-privacy-controls`) and locate **Encryption keys**.
2. Click **Add key**, fill in a **Display name**, and choose **Google Cloud KMS**.
3. Tick the checkbox confirming that you have read the CMEK documentation, then click **Continue**.
4. Make sure your key has the **Organization label** displayed in the dialog box.
5. Paste the key's full resource name into **Key resource name** and click **Add**.

The resource name follows this format:

```text
projects/<your-project-id>/locations/<region>/keyRings/<your-keyring-name>/cryptoKeys/<your-key-name>
```

Adding the key can't be undone, and the organization gets only one.